An English question can be paired with a request for an answer in a different, fixed language in a single Messages API call. This Python example, using Anthropic's SDK and Claude Opus 5.6, asks for Japanese no matter what the user writes in; naming French instead would request French.

```python
import anthropic

client = anthropic.Anthropic()

message = client.messages.create(
    model="claude-opus-5-6",
    max_tokens=1024,
    system="Always respond in Japanese, regardless of the language the user writes in.",
    messages=[{"role": "user", "content": "When does my order ship?"}],
)

print(message.content)
```

The language rule sits outside `messages`, in the `system` parameter.